**Glossary: terms for Claude progress updates (beta)**

These entries apply to Claude API models that support progress updates, such as Claude Opus 5.6 and Claude Fable 5.2.

**Progress update.** A note from Claude that introduces a tool call. It occupies a `thinking` block of its own and has its own signature:

```json
{
  "type": "thinking",
  "thinking": "Tokens in auth.py last an hour. Checking whether session.py refreshes them.",
  "signature": "Es8CCkYICxIM..."
}
```

In this example, a `tool_use` block for `read_file` comes next.

**Placement.** Within `content`, any reasoning block comes first, then the update, then immediately the `tool_use` or `server_tool_use` block. A tool call gets at most 1 update. Claude is free to skip it, so code must accept tool calls that have none.

**Interleaved thinking.** A feature that updates do not depend on. Updates occur whether or not it is in use, and one response may contain both.

**Update text.** A summary of the note. A sentence or two is normal, but the length is not something to rely on. Claude receives the complete note again when the block is sent back.

**Token accounting.** `usage.output_tokens` includes the note at its unsummarized length. `thinking_tokens` leaves it out.

**`display: "titles"`.** A thinking setting under which an update block carries one thinking title at most. When a response stops early and ends in a stand-in update for the unfinished work, that block reads `This part of the response was interrupted before it finished.` with a newline after it.

**`type: "between_tools"`.** A thinking setting for Claude Sonnet 5.5. It needs no beta, produces no reasoning blocks, and makes every `thinking` block with text a progress update.